Tomás wonders how a test suite will know that one method in his pet-food store's backend is still a placeholder. The commerce-builder plugin's `/author-commerce-evals` command has Claude begin by reading the `## Commerce agent decision record` section of the project's `CLAUDE.md`. The record gives the role, with one dataset per agent when both shopping and merchant roles exist. It gives the v1 index, so cases cover only indexed flows, plus a refusal case for an unindexed write flow. It gives the renderer modes; `ui` events exist on every surface, so component assertions stand. It also names stubbed methods, whose cases carry a skip reason, and absent systems, whose case rows are replaced. Without the record, Claude first gets the role, the flow set and a source of real ids. A fixture-backed backend counts as a catalog.